**Diagnosing MCP failures across messages, batches and agents at once**

Suppose batched requests with `mcp_servers` all come back `errored`, and Claude Managed Agents sessions can no longer use Model Context Protocol (MCP) servers. Both symptoms match an organization whose admin has switched off **Allow access to the MCP connector** in the Claude Console. A direct Messages API request that includes `mcp_servers` shows the cause plainly, since in that state it fails with the code `organization_mcp_servers_disabled`. The setting exists only on the Claude API, Claude Platform on AWS, and Claude Models on Google Cloud (Anthropic managed).